"Production-Grade Agents on Claude Sonnet 5: Live with Zed and ClickHouse" is an Anthropic webinar available on demand. It gives an inside look at how two companies, Zed and ClickHouse, run real agentic workloads on the Claude Sonnet 5 model in production and at scale. The featured speakers are Neel Chotai, a backend engineer at Zed; Ryadh Dahimene, who works in AI/ML product at ClickHouse; and Musa Mohannad, who works in Applied AI at Anthropic.